Custom subagents that Claude spawns from the main conversation in Claude Code begin in the background without any configuration. Claude can still ask to wait for one, though. If a particular subagent should remain in the background in that case as well, add `background: true` to the YAML frontmatter of its definition file.